Enterprise value and equity value in billions of dollars, along with a price per share, are reported three times in an equity research initiation report's discounted cash flow (DCF) work: once for the Bear case, once for the Base case and once for the Bull case. The resulting table is the Scenario Analysis that follows the sensitivity heat map in the DCF Analysis part of the report template of Anthropic's initiating-coverage skill (equity-research plugin, anthropics/financial-services repository).